**Q: Calling Claude Managed Agents with raw curl. What beta header value do I need, and we might move to Bedrock later. Is it there?**

The beta header value is `managed-agents-2026-04-01`. Claude Managed Agents is available on Amazon Bedrock, also in beta, but some of the behavior around defining agents works differently there, so check the Bedrock-specific guidance for Claude Managed Agents before you migrate. In total the beta covers four platforms: the Claude API, Amazon Bedrock, Claude Platform on AWS, and Claude Models on Google Cloud (Anthropic managed). All four carry beta status.